An administrator browsing a customer-owned bucket under Enterprise Frontier Safeguards (beta) will find data that the team can't read, although the storage belongs to the company. That is expected. The data consists of prompts, responses, and the model's reasoning, and the encryption is in Anthropic's format. It's there so that automated safety monitoring can use it. Anthropic calls this category Sealed Safety Data.